**We want to turn the workshop agent into something real this week. I was planning to rewrite all the mock tools in one big pass. Good plan?**

The Claude Agent SDK workshop advises against it. The workshop (`anthropics/agent-sdk-workshop`) has 19 tools, all mocks that read static JSON, and its guidance is to start narrow: swap one tool to a real API, verify that it works, then expand. Don't rewrite all 19 at once. Each swap replaces the body of one `@tool` function while its name, description and input schema stay the same. You might begin with `search_knowledge_base`, confirm that it works against your real wiki search, and then move on to another tool such as `get_ticket`.